Priya restarts the MCP Inspector a dozen times each afternoon while debugging her Model Context Protocol (MCP) server. A small helper script of hers talks to the Inspector's web backend, and after every restart she has to paste a new credential into it.

That credential is the session token, and the web backend generates a random one on each launch. Setting `MCP_INSPECTOR_API_TOKEN` pins it to a value she chooses, so her script keeps working across restarts:

```bash
MCP_INSPECTOR_API_TOKEN="$MY_FIXED_TOKEN" mcp-inspector --web
```

Her teammate's shell profile still exports `MCP_PROXY_AUTH_TOKEN`. That is the deprecated v1 name for the same setting. The web backend uses it only when `MCP_INSPECTOR_API_TOKEN` is unset, so when both are present the new name decides the token. Priya moves the team's scripts over to `MCP_INSPECTOR_API_TOKEN`.